`ClaudeAgentOptions.verbatim_prompts` was added in version 0.2.158 of the Claude Agent SDK for Python and defaults to `False`. When it is `True`, user messages are delivered to the CLI exactly as written, with no `@path` file expansion and no slash-command dispatch. Untrusted text inlined into a prompt therefore cannot trigger unintended file reads or command execution through those features. The option works with `query()`, `ClaudeSDKClient.connect()` and `ClaudeSDKClient.query()`, for string and async-iterable prompts alike. It requires CLI 2.1.248 or later, and the SDK logs a warning on older CLIs.

```python
options = ClaudeAgentOptions(verbatim_prompts=True)
```